# Worked example: taking over a colleague's model with Claude for Excel

An analyst inherits a forecast workbook with several tabs and needs to understand it. Her organization's admin has already deployed Claude for Excel, the add-in that brings Claude into Excel.

**Activating the add-in.** She works on a Mac, so she opens Tools, Add-ins, activates the Claude add-in, and signs in. A colleague on Windows would reach it from Home, Add-ins.

**Tracing a number.** Her first prompt is:

> Walk me through how the revenue number in cell C42 is calculated.

Claude for Excel is built for this kind of request: it can trace assumptions, explain formulas, and show how a figure was derived. The answer includes cell-level citations, and she clicks each one to jump to the cell that it refers to. Because the add-in works across multi-tab workbooks, the model's spread over several tabs is within its scope.

**Repairing an error.** One tab shows a calculation error. She asks Claude to find it, since the add-in can identify and resolve errors together with their root causes.

**Adding outside context.** For information that is not in the workbook, Claude for Excel has connectors, which pull external context in. S&P Global, LSEG, and Daloopa are examples. Any Skills that she has enabled, meaning reusable task recipes, are applied automatically as she works.

**Filling a template.** Finally she asks Claude to populate her team's existing template. Without a template, she could have asked it to generate a new model.